**Turning tool behavior off with anthropic-sdk-typescript**

To switch tool calls off, a project built on Anthropic's TypeScript SDK relies on support that was released on 2025-02-28 as version 0.39.0. Switching off only the parallel use of tools was supported almost five months earlier, on 2024-10-04, in version 0.28.0. A release between those two, such as 0.33.0, postdates the parallel tool use option and predates the option for disabling tool calls.